SKILL.md is the file in which a Claude Code skill is written, and it needs valid frontmatter. A skill is guidance that Claude Code reads automatically when a request matches it. The Claude Academy course "Introduction to agent skills" teaches how to create a skill from scratch with valid SKILL.md frontmatter and how to verify that the skill loads.